`disableEssentialTelemetry` and `disableNonessentialTelemetry` turn off Claude Desktop's two kinds of telemetry. Set both to `true` in a temporary profile, the one deployed with `bootstrapEnabled` set to `false` while the bootstrap server is unavailable. The bootstrap server is the HTTPS endpoint that normally returns each user's configuration, and without one, both kinds of telemetry are on by default.